**My handler nudges any thread that goes idle, assuming it wants more input. Safe assumption?**

Not in a Claude Managed Agents (beta) multiagent session. The `session.thread_status_idle` event has two readings. The thread may be awaiting input, as you assumed, or it may have paused because the session's shared budget, the single spending cap that all threads draw on, was reached. The second case arrives with `stop_reason: budget_reached`.

The event name is identical either way, so branch on `stop_reason` before acting. You probably have the logic already: the field has the same shape as `session.status_idle.stop_reason` on the session-level idle event, so one parser serves both. The event's `session_thread_id` and `agent_name` tell you which thread went idle.